# Advice column: "Will my release-notes agent still work if we self-host?"

*My agent on the hosted Claude Managed Agents service summarizes release notes from the web. My company is considering self-hosted Claude Managed Agents. How do I get in, and what should I watch for? I was also planning to keep the list of links in a file.*

Start with access. If your Claude Console organization already has it, sign in to the Claude Console and switch to that organization. If not, the request goes to your Anthropic account team.

Next, talk to whoever will operate the server. The web tools, `web_search` and `web_fetch`, are off by default on a self-hosted server, so your agent has no use of them until the operator turns them on. After that, the web search and web fetch restrictions on your agent decide what it may read, the same as on the hosted service. Tell the operator what your sessions contain, because queries and URLs can carry session text to the inference provider's search service and to the sites being read.

Change your plan for the links. An agent can't fetch a URL whose only appearance is in a file, and the same holds for a system prompt or an MCP tool result. Have your application put the links in a user message.

Finally, count the pages. Each fetch means another model request, billed by the inference provider, so a run that fetches ten release notes adds ten requests.